**The research lead's `system` prompt as delegation policy**

The `system` prompt of a research lead in Claude Managed Agents (beta) says how to delegate and names the worker, here "Web researcher". It covers parallel spawns with one self-contained task each, plus the condition for starting a workflow run, the mechanism for work with many pieces. The delegation part of the prompt, as passed to `client.beta.agents.create` in Python:

```python
system="Plan the work. Delegate each independent, reading-heavy question to Web researcher, one self-contained task per spawn, several in parallel. When there are more questions than a few spawns can cover, start a workflow run that gives each to Web researcher."
```